Finding the root cause of tricky bugs, working through support tickets, and running self-serve data analysis in shared channels were all jobs that Anthropic teams had been handling with help from Claude inside their chat tools. Anthropic reported on August 28, 2026 that this use had gone on over the previous several months, and the product behind it was Claude Tag.